**I assumed the Asana plugin for Claude Code works as soon as it's installed, with nothing to configure. Am I wrong?**

That assumption is mistaken. The Asana plugin requires you to set up your own Asana OAuth app, which means installing it is only the first step. After the install, run this command in Claude Code:

```
/asana-setup
```

The setup is a one-time job, so it is not repeated for each session of work. The order matters: install the Asana plugin first, then run the command. OAuth is the authentication method that the plugin uses with your Asana account.